An open-source maintainer wants every plugin of a static site generator inspected, without sixty Claude conversations starting at the same moment. Anthropic's orchestration mode example separates two limits. `MAX_TOTAL_SUBTASKS` bounds how many prompts one call to its `Workflow` fan-out tool accepts, and `MAX_CONCURRENT` (10 in the Python version) bounds how many subagents are in flight. The PHP port runs them sequentially and ignores `MAX_CONCURRENT`.

```python
subtasks = all_subtasks[:MAX_TOTAL_SUBTASKS]

def run_one(prompt: str) -> str:
    try:
        return journaled(prompt, lambda: run_subagent(model, prompt))
    except Exception as error:
        ...  # return an error string for this subtask
```

Prompts beyond the total are dropped by the slice. Each remaining prompt passes through `journaled`, which reuses results saved by earlier runs. Failures are isolated: a broken subagent becomes an error string while the other plugins are still checked. Fan-out multiplies token usage, so it suits work that justifies the cost.